An in-house legal team that wants each new contract held to its own review standard can write that standard down once in Spellbook. The team records how it handles master service agreements and NDAs, which points it negotiates and which it concedes, and from then on Spellbook's Claude-powered agents apply the same rules to each subsequent contract. The feature that holds these codified standards is called Playbooks.